Mechanics using a repair-shop assistant attach a photo of a worn brake part, chat with Claude Haiku 5.5, then return after lunch. The app sends photos by signed URL, and by then the link has expired. The developer considers making links permanent, fearing that a new link counts as editing an earlier message.

That workaround is unnecessary. Claude Haiku 5.5 has preserved thinking, where changing an earlier message can invalidate the thinking after it and fail the prefix check. For a file sent by URL, though, what the Claude API compares is the bytes it fetched. A freshly signed URL for the same photo yields the same bytes, so swapping it in is fine.

The condition is that the file stays the same. If the content behind a URL can change, the app should send a `file_id` or base64 from the first request.